**Strict enums are risky for Safety Case message data**

Modeling a flagged message with fixed enums, in a database column or a validation schema, assumes the list of types is final. For message reads in the beta Safety Cases API it isn't, because Anthropic can introduce additional types. Let unknown values pass through your tooling. Three fields are open-ended in this way: `actor`, `read_reason`, and `content_unavailable_reason`.